**Asking a user before retrying a refusal: watch the clock**

Some applications show a "try another model" button after a refusal and wait for a click. With the Resumable Messages beta on the Claude API, that wait counts against a limit, because the request must go out again within 5 minutes. The second request identifies the refused turn by carrying the token from the refusal. That token is read from the response at `stop_details.resumption.token`, and the request field that receives it is `resumption.token`.